Consistency verification for the Access Transparency transparency log (beta, read through the Compliance API) asks the log to prove that it extends a checkpoint you kept, a checkpoint being a signed commitment to all entries at that time. If the log signed that checkpoint for you and can no longer produce the proof, the log has failed verification. Record the outcome as a verification failure and do not class it as a usage error.